Priya keeps the books for a family furniture shop. She likes the idea of an assistant working inside her email and other apps, but she worries that it might send a message or buy something without her seeing it first.

Claude Duet, a proactive agent in research preview, can get things done in the apps she connects, and she sets the limits. It is built to check with her before important actions, such as sending an email or making a purchase. That check is not guaranteed: Claude Duet won't always ask first, for example when it runs a task she has scheduled. If there is something in a connected app that Priya doesn't want it to do, she can turn off that connector's tools in her connector settings.